Migrating a codebase might keep an agent busy for hours and take one tool call after another. Compiling a report every Monday is a different pattern, in which the same agent run recurs on a cron schedule. Anthropic's beta harness, Claude Managed Agents, is designed for jobs of the first kind, from minutes to hours long with multiple tool calls. For the second kind it offers a feature named scheduled deployments.